**Q: I want users to be able to ask Claude questions about long material like a whole book or a podcast transcript. Can I just put the entire thing in the prompt?**

You can, and Anthropic recommends prompt caching for exactly this. Prompt caching stores frequently used context between API calls. Anthropic describes "talking to" books, papers, documentation, podcast transcripts and other long-form content by embedding the entire document or documents in the prompt and letting users ask questions of them.

Large document processing is a related use case on Anthropic's list. With prompt caching, Anthropic says, complete long-form material can be incorporated in the prompt without increasing response latency, and that material can include images.